An `additionalProperties: True` tool schema leaves the choice of JSON keys to Claude. In the Claude Cookbook's JSON extraction recipe (April 3, 2024, Anthropic Python SDK), `claude-haiku-5-5` received a description of a tall, bearded man with a scar, a deep voice and a black leather jacket. It called `print_all_characteristics` with six keys that the schema never named:

```json
{
  "height": "tall",
  "gender": "man",
  "facial_hair": "beard",
  "distinguishing_marks": "scar on left cheek",
  "voice": "deep",
  "clothing": "black leather jacket"
}
```